`entra_scope` in the Claude Office add-in manifest accepts a comma- or whitespace-separated list of scopes, and the token's `scp` claim holds them as a space-joined list. All scopes must target the same resource, because one access token has one `aud`. A list spanning two APIs will fail or silently honor only one. If every consented scope is needed, `/.default` is preferred over enumerating them.

```
entra_scope=api://<guid>/use_llm,api://<guid>/admin
```